Long conversations with Claude Fable 5.2 sometimes need trimming, but editing earlier turns invalidates the later thinking blocks, and the Messages API rejects such a request by default. Otherwise, only adding to the end of the history preserves all thinking and maintains a high cache hit rate. When the history must shrink, two features avoid the rejection: context editing, or a form of compaction in which no earlier turns remain after the summary.